The backend of a language-tutoring app counts Claude usage at a gateway that looks for `X-Api-Key`. After moving to v1 of `@anthropic-ai/sdk`, the gateway no longer finds a key. The developer adds the header by hand and then notices the key going out twice, under two header names.

The Anthropic TypeScript SDK v1 uses Claude API version `2026-10-21` and sends `apiKey` as `Authorization: Bearer <key>`. Keeping the old header takes two entries in the client's `defaultHeaders` option:

```typescript
const client = new Anthropic({
  apiKey,
  defaultHeaders: { "X-Api-Key": apiKey, Authorization: null }
});
```

The first entry sets the header that the gateway expects. The second, `Authorization: null`, stops the key from going out in `Authorization` as well, which removes the duplicate. The Claude API accepts a key in either header, so the request still authenticates.